On Monday mornings the activity panel at a property management firm shows Claude organization events from days ago and only inches toward today. Its collector makes one Compliance API Activity Feed request per run, saves the position, and reports success.

One response is one page. When the collector passes a cursor (its saved position) as `before_id`, the page that comes back sits right next to that cursor, and a catch-up loop advances toward the present a page at a time. While `has_more` is `true`, the collector is still behind. The pages it skipped are the newer ones, lying between the response's `first_id` and now, and they stay unread until the loop finishes or runs again.

The fix is to keep calling `GET /v1/compliance/activities` with the latest `first_id` as `before_id`, and to persist the cursor only after `has_more` is `false`.